**Budget-driven transitions between running and idle**

The session's budget acts as a switch for workflow runs, the background executions of agent-written programs in Claude Managed Agents (beta):

- Budget reached: a running run pauses, and `workflow_run.status_idle` is sent.
- Run started after the budget is reached: it begins idle.
- Budget raised or removed: the run resumes, and `workflow_run.status_running` is sent.

The last step has an exception. If an interrupt paused the run as well, changing the budget does not make it run again.